**Q: Our managed settings force gateway login in Claude Code. My understanding is that this alone switches analytics off from the first launch. Still right?**

That belief is out of date. Claude Code 2.1.251 (August 28, 2026) changed analytics so that they no longer turned off before sign-in solely because managed settings force gateway login, or because those settings cannot be read. Analytics stayed off in two cases: once the user was signed in to the gateway, or via `DISABLE_TELEMETRY`. To have analytics off in the period before gateway sign-in, use `DISABLE_TELEMETRY`.